Three ECR read actions, `ecr:GetAuthorizationToken`, `ecr:BatchGetImage` and `ecr:GetDownloadUrlForLayer`, must be allowed on resource `*` for the AgentCore execution role in the Long-Horizon Coding Agent demo. Since the project's CDK stack leaves them out, its `LEARNINGS.md` has the deployer grant them by hand through an inline policy on the role. Their absence produced this error when the demo was deployed to a new AWS account:

```
ValidationException: Access denied while validating ECR URI
```

The command that raised it was `create-agent-runtime`, part of `aws bedrock-agentcore-control`.